A purification technician plans to put a designed protein through an acidic step and wonders what in the sequence could break or become chemically modified. Binder Gauntlet, the de novo miniprotein binder skill in Anthropic's anthropics/life-sciences repository, covers three such liabilities in its developability checks reference. A D-P pair is an acid-labile bond, subject to cleavage at low pH. M and W, and also exposed H and C, are oxidation liabilities when their side-chain relative SASA (solvent-accessible surface area) is above about 20%; buried Met is low risk. The N-glycosylation sequon is N-X-[S/T], where X is any residue other than P. That sequon only matters if the protein is ever expressed in eukaryotic hosts, but the reference says to report it anyway, so she may see it listed even for a bacterial product.